When a laptop loses its internet connection during a Claude API call, the Anthropic Python SDK signals the network error with `anthropic.APIConnectionError`. A call that names an invalid model or endpoint fails differently, with `anthropic.NotFoundError`. If the API treats the call as a bad request, the exception is `anthropic.BadRequestError`, and binding it with `as e` makes the explanation readable through `e.message`.

```python
try:
    reply = client.messages.create(
        model="claude-opus-5-6",
        max_tokens=1024,
        messages=[{"role": "user", "content": "Name a prime number"}],
    )
except anthropic.NotFoundError:
    print("Check the model name and the endpoint")
except anthropic.BadRequestError as e:
    print(e.message)
except anthropic.APIConnectionError:
    print("Network problem")
```